`agent_proxy_forward_complete` is the log line that Claude Code's self-hosted Agent Proxy writes for each request it reads and finishes forwarding. The log is JSON lines, written to standard error or to the file that `SELF_HOSTED_AGENT_PROXY_LOG_FILE` names. Two kinds of traffic are exceptions: GitHub traffic that the proxy relays, and WebSocket connections to the Anthropic API.